**Q: What does FutureHouse say Claude does when the evidence is thin?**

Skarlinski of FutureHouse, a research automation nonprofit, said that Claude flags the gap. In Anthropic's case study on FutureHouse, Skarlinski called Claude "a very discerning model" and continued: "When evidence is insufficient, it will clearly indicate this rather than hallucinating an answer, which is crucial when explaining molecular mechanisms or gene interactions." Hallucinating here means making up an answer that the evidence does not support. This is FutureHouse's own assessment, and the remark names no model version; the one version Skarlinski names in the case study is Claude 3.7, in a separate comment about orchestration. Recognizing uncertainty was the first of three capabilities FutureHouse cited for choosing Claude.